**Q: I paste customer emails straight into my agent's prompts. What if one contains something like `@path` or starts with a slash command? Can I switch that handling off?**

Yes. Version 0.2.158 of the Claude Agent SDK for Python added `verbatim_prompts`, which defaults to `False`:

```python
options = ClaudeAgentOptions(verbatim_prompts=True)
```

When it is `True`, user messages reach the CLI exactly as written, with no `@path` file expansion and no slash-command dispatch. That stops untrusted text inlined into a prompt from triggering unintended file reads or command execution. The option works with `query()`, `ClaudeSDKClient.connect()` and `ClaudeSDKClient.query()`, for both string and async-iterable prompts. It requires CLI 2.1.248 or later, and on older CLIs a warning is logged.